**Q: Our APIs already sit behind our own OAuth server. Do we still have to build and run a gateway for Claude Tag?**

You don't. Federated agent access has an Authorization server connection type for this setup. Your OAuth 2.0 authorization server accepts Claude Tag's signed identity token as a JWT bearer grant (RFC 7523) and returns an access token for your APIs. It is the right choice when your APIs are already protected by your own OAuth server and you'd rather issue its tokens than run a gateway. Your server decides what the agent may do. Its operator configures it to trust Anthropic's issuer and to check that each token's subject belongs to your organization.